The Zoho Projects plugin for Claude has six MCP (Model Context Protocol) tools for task lists in Zoho Projects:

- `getTaskListsByPortal`
- `getAllProjectTaskLists`
- `getTaskListDetails`
- `createTaskList`
- `createDefaultTasklist`
- `updateTaskList`

Three retrieve task lists or their details, two create them and one updates them. The spelling of `createDefaultTasklist` differs from the other five names: it has a lowercase "l" in "Tasklist", where the others use "TaskList".